Job seekers use an interview prep agent that builds a dossier on an employer from web searches. The agent's code continues once after an early stop, yet the deepest dossiers still come back incomplete.

Any agent loop on the Claude Messages API that uses server tools such as web search should handle `pause_turn`, the stop reason for a server-side loop that reached its iteration limit. The default limit of 10 iterations applies to each request, so a continuation can pause again, and the handler has to cover repeated pauses. In Python, with `messages` and `tools` from the first request:

```python
while response.stop_reason == "pause_turn":
    messages.append({"role": "assistant", "content": response.content})
    response = client.messages.create(
        model="claude-opus-5-6",
        max_tokens=4096,
        messages=messages,
        tools=tools,
    )
```

This loop sends no container ID, which a response with a `container` calls for. It also doesn't apply to requests that enable Resumable Messages (beta), which continue with a resumption token.